**Memo to a support team lead: what engineering needs from you, and what comes back**

Our Claude support agent currently answers from fixed text in its prompt. Client-side tool use on the Claude API lets it take actions and retrieve information dynamically during a chat. A client-side tool is a function that our application runs when Claude asks for it.

**What we need.** The work begins with a list of the external tools or APIs that the prompt should use. Please send the systems you want on that list. Anthropic's car insurance example begins with a single tool for calculating a quote, and we will start the same way.

Each item becomes an entry in the `tools` list passed to `messages.create`. An entry has three keys, and you can help word the second:

1. `name`, which is `"get_quote"` in the example.
2. `description`, which there reads "Calculate the insurance quote based on user input. Returned value is per month premium."
3. `input_schema`, which defines the arguments that the tool takes.

**What you will get.** Reading a prompt says little about how well it works. That is hard to know before it is deployed in a test production setting and run through evaluations. We will therefore build a small app from the prompt, the Anthropic SDK and Streamlit, a Python framework that supplies the chat interface.

Behind the interface sits a `ChatBot` class in `chatbot.py` that encapsulates our interactions with the SDK. It has two main methods: one calls the API to generate a message, and the other processes each thing the customer types. A team working in another language would put the same class in an equivalent module.